**Is copying just the `tool_use` blocks enough when I echo Claude's turn back?**

*I was about to rebuild the assistant message block by block before sending tool results. Java, beta Messages API.*

No rebuilding is needed. The beta `MessageCreateParams.Builder` in the Anthropic Java SDK has `addMessage(response)`, which takes the `BetaMessage` you received and adds it to the next request unchanged. That covers the whole reply, including any thinking blocks it contains alongside the tool calls.

```java
createParamsBuilder
    .addMessage(response)
    .addUserMessageOfContentBlockParams(toolResults);

response = client.beta().messages().create(createParamsBuilder.build());
```

In this snippet, `createParamsBuilder` is the builder you used for the previous request, and `toolResults` is a `List<BetaContentBlockParam>` with one `tool_result` for each `tool_use` block. Claude's reply goes in first, followed by the user message that carries the results.